A developer at a game studio is writing a Python tool that drafts dialogue for side characters with Claude. The credential she was given covers the whole organization, and she needs her calls to say which workspace they are for.

On Claude Platform this is stated in a request header. When the API key used with the Anthropic Python SDK is a personal or service account key scoped to the organization, the workspace ID is set in the `anthropic-workspace-id` header:

```
anthropic-workspace-id: <the workspace ID>
```

The condition fits her case, since her key is a service account key with organization scope. The key itself still comes from the `ANTHROPIC_API_KEY` environment variable by default, and the header adds the workspace. The Python SDK offers a per-request option for selecting the workspace.